An empty entry in a project tag filter has a special effect in the Usage and Cost Analytics API on Claude Platform (beta, header `analytics-usage-cost-2026-08-24`). If the entry is on a tag key that the organization hasn't created, it matches all usage, and the report is not narrowed by it. This is the reverse of sending a value on such a key, which matches nothing. The tag key is what to verify when a filter returns everything.